A manager at a marina wants a yes or no by lunch: can Claude really reach the machine in the harbor office, where the slip-booking tools will live? The developer has finished the quickstart for MCP tunnels, a Claude Platform research preview that connects Claude to a private MCP server, and needs a demonstration anyone can follow.

The quickstart's final test is one message. In a Claude Console session whose agent has the tunnel added, with **Subdomain** `echo` and **Path** `mcp`, she types:

> Use the hello tool to greet tunnel.

The sample server exposes this Python tool:

```python
@mcp.tool()
def hello(name: str = "world") -> str:
    """Say hello to someone."""
    return f"Hello, {name}!"
```

The session should display a tool call and then its result. Seeing that pair means the tunnel is verified end to end, with nothing listening on a public port.